**`customer-bucket-setup-gcs.tf`**

`customer-bucket-setup-gcs.tf` is the Terraform setup file for customer-owned storage on Google Cloud in Enterprise Frontier Safeguards (EFS), a beta Claude Platform feature. You download it from the Claude Console. Applying it creates:

- the bucket
- an `HSM` Cloud KMS key that encrypts the bucket
- custom roles
- grants to Anthropic's accounts

Beyond creating those resources, the file prepares the bucket to hold Transcripts and Safety Cases.